**What a Claude Enterprise plan and `read:analytics` give access to**

Before pulling per-user activity figures from the Claude API, check the plan and the key. The data is offered to organizations on a Claude Enterprise plan, and the calling API key has to hold the scope named `read:analytics`. With both in place, the organization can call the beta analytics endpoint List User Activity at `GET /v1/organizations/analytics/users` to read metrics for its members.